A postdoc named Tunde wants to try Anthropic's research tools for biology on his own first. If they help, his lab head will want the whole group on them, and the pharmaceutical company they collaborate with may ask about a much larger rollout. He needs to know which kind of account each of them should have.

The features and tools in question belong to Claude for Life Sciences, which adds specialized capabilities for life sciences researchers and organizations to Claude. Access depends on who is using it. As an individual, Tunde can reach them from a Claude Pro, Claude Max or Claude Ultra account. His lab, as a team, would get access through Claude for Work. The pharmaceutical partner's questions about Claude for Life Sciences for enterprise should go to Anthropic's Sales team.